**Did the latest pull from the repository work?**

An on-call engineer, Lucía, hears that a Plugin update merged into the company's repository has not shown up. She wants to know how the plugin marketplace's most recent synchronization went.

In the public-beta Anthropic Terraform provider, items of the `anthropic_beta_plugin_marketplaces` data source carry `sync_status`, the outcome of the most recent synchronization. It is one of `success`, `in_progress`, `failed_content`, `failed_transient`, `failed_auth` or `failed_limits`. A value the API does not yet name is returned as stored.

```hcl
data "anthropic_beta_plugin_marketplaces" "all" {}

output "sync" {
  value = { for m in data.anthropic_beta_plugin_marketplaces.all.items :
    m.id => m.sync_status }
}
```

Null does not signal a failure. The attribute stays null until a synchronization is first attempted, so it is always null for a `manual` plugin marketplace, whose Plugins are uploaded rather than synchronized.